**Keeping a new `objects` or `refs` folder in Claude Code**

A new folder named `objects` or `refs` can be renamed or deleted by Claude Code after a command run under Bash sandboxing ends. Bash sandboxing is the feature that runs Claude's shell commands with limits on writes and hosts. Two conditions together keep such a folder in place. Start Claude Code sessions with no `HEAD` file or `HEAD` symlink beside the folder, and leave something inside the folder so that it isn't empty.